**Architecture decision record: orchestrator for a Claude research tool**

**Context.** Our tool answers research questions through the Claude API using one frontier model. Most questions are routine searches; a nightly job also digests a document collection larger than any context window. A few questions dominate the bill, which matches Anthropic's observation of a 20-problem research run where two problems carried 43% of the spend. Such concentration appears even when every task succeeds.

**Options.** Anthropic has measured exactly two shapes in which a pair of Claude models can outdo one. In the advisor, a cheaper executor drives the loop and consults a frontier model on hard decisions. In the orchestrator, a frontier model plans and passes bulk work to cheaper workers. Either is an architecture change and gets validated as such. This record concerns the orchestrator.

**Decision.**

| Workload | Choice | Evidence from Anthropic's runs |
|---|---|---|
| Nightly digest, many independent pieces exceeding any context window | Trial the orchestrator | About half the cost of the frontier model solo, with a lower score |
| Routine searches | Trial it as tail insurance | About half the average cost, and less still at the expensive tail |
| Hard searches | Keep the single model for now | The routine-search result reversed on the harder full set |
| One dependent chain, or work fitting one context | No orchestrator | The coordinator's model alone at lower effort won every such measured case |

**Consequences.** The orchestrator pays for a plan, a handoff and a merge that a lone model gets free, so it needs bulk to delegate. The digest owner must accept or reject the score loss once our eval quantifies it. The published figures give direction only; our own measurements decide.